"The agent just stopped," reports a podcast studio's developer. His Claude agent requested two things in one turn, a transcript lookup and an audio export. His service returned the transcript, then hit a bug and never answered the export.

Both functions are custom tools in Claude Managed Agents: his application runs them and replies to each allowed `agent.custom_tool_use` event with a `user.custom_tool_result`. The session continues once every blocking call is resolved, so a single open call is enough to hold it. He needs to answer the export. If its `evaluated_permission` is `ask`, that starts with a `user.tool_confirmation`, and the export runs only after approval.

Async tools behave differently: with them the session can stay `running` in the meantime. A `running` status then doesn't show that every call has been answered.